**Pointing a Compliance API request at one Artifact version**

To fetch the content of a single version of an Artifact through Anthropic's Compliance API, a caller needs two values: the ID of the Artifact and the ID of the version. Both go into the URL path as strings rather than into the query string. The first fills `artifact_id` and the second fills `version_id` in this `GET` route:

```
/v1/compliance/apps/code/artifacts/{artifact_id}/versions/{version_id}
```

The operation that takes these two path parameters is called Download Code Artifact Version Content, and its response body is the version's content, streamed in chunks with no `Content-Length`.